On a laptop used to prototype a hiking-trail description writer, the Java code opens with a home-made helper that reads a key from a text file and falls back to a string pasted in the class. None of that is needed with the Anthropic Java SDK. The default way to create a client for the Claude API looks up credentials in the environment:

```java
import com.anthropic.client.AnthropicClient;
import com.anthropic.client.okhttp.AnthropicOkHttpClient;

AnthropicClient client = AnthropicOkHttpClient.fromEnv();
```

`fromEnv()` resolves credentials from the `ANTHROPIC_API_KEY` variable, or the `ANTHROPIC_AUTH_TOKEN` variable, or a profile from `ant auth login`. It is the preferred choice for local development, and a key should not be hardcoded. The developer sets one of the variables or logs in with `ant auth login`, then deletes the helper.